Two developers at the same agency have different starting points. One is building a store assistant from nothing; the other inherited a half-finished one from a previous contractor. Both have the commerce-builder Claude Code plugin from `anthropics/commerce-agents` installed.

The first types:

```
/scaffold-commerce-agent a shopping assistant for our store
```

That command asks about his stack, plays the plan back to him, and builds the project. From there, `/add-commerce-flow` and `/author-commerce-evals` continue the work. His colleague skips scaffolding and uses `/review-commerce-agent`, which starts from an agent that already exists.

Neither has to memorize these names. Each command in the plugin also runs when a request matches its description, so a plainly worded request in Claude Code can trigger it and naming the command is optional.